Sam opened his morning call briefs from Claude and found attendees and email history but nothing about open opportunities. On another day the briefs weren't finished when he sat down. He assumed the CRM link was broken.

Approvals are one thing to check. His briefs come from a scheduled task, a request Claude runs on a recurring schedule, and the task relies on connectors, which give Claude access to tools such as his calendar, email and CRM. When a connector tool needs his approval during a run, the run may wait for his answer, or it may finish without that tool. Either outcome could look like what Sam saw. Scheduled tasks have an approval mode of their own, so opening the task and checking its mode tells him how it is set.